**Q: Claude saved a wrong note about our project in Slack and keeps using it. How do I get rid of it?**

The notes Claude Tag saves are its memory, and there are two ways to remove one. You can tell Claude in the channel to forget the entry. Alternatively, an Owner can delete a memory file, which requires the Owner role. Open the workspace's page from the **Channels** tab in the Claude Tag admin settings, or a channel's page when that channel has memory of its own. Choose **View memory files** from the **⋯** menu if it's listed, pick a file, and select **Delete**.

Claude stops reading the entry, but earlier versions of that memory stay stored until the workspace's or channel's data is deleted.